`deny_message` carries the reason you type when refusing a tool call in the terminal view of `ant beta:sessions connect` (`ant` CLI 1.32.0 or later). It travels in the `user.tool_confirmation` event that the CLI sends to the Claude Managed Agents session. The input line turns into **Allow tool call?** whenever a call is waiting for approval, which happens under an `always_ask` policy, or under `auto` when the server reaches no determination. You choose **Yes**, **No**, or **No, and tell the agent why**.